**The `agent` field of a Bedrock session**

`agent` embeds the agent's configuration in the example session object returned by Archive Session, the beta Claude API endpoint for archiving Managed Agents sessions on Amazon Bedrock. Its keys are `id`, `name`, `description`, `system`, `model`, `mcp_servers`, `multiagent`, `skills`, `tools`, `type` and `version`. The nested `model` object has four keys of its own:

```json
"model": {
  "id": "us.anthropic.claude-sonnet-5-5",
  "effort": {
    "type": "low"
  },
  "inference_geo": "inference_geo",
  "speed": "standard"
}
```